Priya manages a reporting product and has one paragraph describing a problem: customers rebuild the same filters every morning. Design review is coming, and she needs a full spec but keeps staring at an empty document.

Claude Cowork fits this job. It can turn a product problem statement into a structured PRD (product requirements document) with the open questions flagged. Priya drags her team's PRD template, a recent PRD whose depth she likes, and her research notes into one folder on her machine, then points Cowork at that folder. She asks Cowork to interview her about the problem first, draft the PRD in the template, and flag every open question for design review. Cowork reads her files and writes the new PRD back to the same folder, where she checks it before sending it on.